"Value this company" is all that a startup's finance manager has typed as a test so far, and she has no checklist for judging what comes back. She needs a more thorough trial for the valuation package she gave Claude.

The Claude Cookbook notebook "Building custom Skills for Claude" (October 15, 2025) offers a pattern in the way it tests its Financial Modeling Suite, an example custom skill, alongside Anthropic's `xlsx` skill. The prompt supplies three groups of inputs for a company called TechCorp: three years of historical financials, projections such as 3% terminal growth, and market assumptions (WACC 10%, tax rate 25%, net debt $200M, 100M shares outstanding). It then requests a discounted cash flow model in Excel with five named parts:

1. Revenue projections
2. Free cash flow calculations
3. Terminal value
4. Enterprise value to equity value bridge
5. Sensitivity table on WACC and terminal growth